**Q: Summing tokens by `trace` gives me totals that look far too high for one Claude request. Bug?**

Probably not a bug, but overcounting. In Claude API OpenTelemetry traces, a request's token usage is recorded on several of its spans, the individual steps that make up the trace. A query that adds token counts across every span therefore includes the same tokens more than once, and the reported spend is inflated.

Change the query so that each token is counted a single time. Anthropic's Counting tokens guidance for OpenTelemetry explains how to do that. Token counts are present in both content modes, Metadata only and Full content.